**Sub-agent spawns and first-request latency in the Agent SDK workshop**

A sub-agent spawn, in which the main agent starts a helper agent to take delegated work, is its own API round-trip. In Stage 2 of Anthropic's Python Agent SDK workshop (anthropics/agent-sdk-workshop), two sub-agents easily add 5–10 seconds, and this is expected. The first API request also needs a few seconds to warm up, while subsequent requests are faster. To rule out a network issue as the cause of slowness, try:

```bash
curl https://api.anthropic.com/
```